A solo immigration attorney has heard that other lawyers share reusable skills for Claude, and she wants to see whether any fit her practice before she commits to one. The Legal Builder Hub plugin (legal-builder-hub, in Anthropic's GitHub repository anthropics/claude-for-legal) includes a skill for this called registry-browser. It searches watched registries, meaning the collections of community legal skills on the plugin's watchlist, and shows each match with its description. It then offers to display a match's full SKILL.md, the file that defines the skill, before anything is installed.

She runs it with this command:

```
/legal-builder-hub:registry-browser
```

The command takes an optional search query as its argument, so she can type the topic she cares about directly after it.